A brewery's tap-list service runs on Google Cloud, and its developer wants Claude to turn brewers' notes into records of a fixed shape. He has seen both an Anthropic managed and a Google managed way to reach Claude there, and wonders whether that choice limits him.

For this feature it doesn't. Claude structured outputs with a raw JSON schema, where plain JSON sent with the request defines the response's shape, are stable on Claude Models on Google Cloud in both forms. They have the same stable status on the other supported platforms:

- Claude API
- Amazon Bedrock
- Amazon Bedrock (bedrock-runtime)
- Claude Platform on AWS
- Microsoft Foundry

He still needs a supported model, such as `claude-opus-5-6` or `claude-sonnet-5-6`.